**Q: My Excel workbook opens fine in Google Sheets, so the Claude extension should work on it like any other spreadsheet, right?**

No. Claude for Google Workspace, the beta sidebar extension, works only in Google Docs, Sheets, and Slides files. Google doesn't support extensions in Word, Excel, or PowerPoint files, even when you open them in Docs, Sheets, or Slides, so Claude won't appear for your workbook.

Convert the file first. For the workbook, choose File > Save as Google Sheets. For a Word document use File > Save as Google Docs, and for a PowerPoint deck use File > Save as Google Slides. Then go to the new file and choose Extensions > Claude > "Open Claude".